# Review notes on a REVIEW.md that was skipped

A teammate's pull request changes `docs/naming.md`. Code Review, the Claude Code feature that reviews GitHub pull requests, ran on it, and the **Claude Code Review** check run carried this wording: "they link to a file this pull request modifies, or carry more links than the review checks". The message means the review skipped the root `REVIEW.md`, the repository's review instructions, or the number of subdirectory `REVIEW.md` files that it gives. Here it was the root file, which has 70 Markdown links and contains these lines:

```markdown
- Follow the [naming rules](docs/naming.md).
- Follow the [logging rules](docs/logging.md
```

**Note 1, whole file.** Seventy links is over the limit. A `REVIEW.md` with more than 64 Markdown links is skipped. Remove at least six to reach 64 or fewer.

**Note 2, logging line.** The closing parenthesis is missing. A malformed Markdown link that the review can't parse is another cause of a skipped file. Repair the link or delete it.

**Note 3, naming line.** The link points at a file that this pull request changes. A link to a changed file or folder gets the file skipped when the review couldn't leave out only the lines with that link. Write the rule in `REVIEW.md` itself.

The revised lines:

```markdown
- Name functions with a leading verb.
- Follow the [logging rules](docs/logging.md).
```

**Note 4, included files.** Because the skipped file is the root `REVIEW.md`, check the files it includes for the same three causes.